**Putting a thread's spans in reading order**

A transcript-style view of a Claude Managed Agents thread comes from ordering its OpenTelemetry spans by start time. The spans have to be narrowed to that thread first, because a session with multiagent orchestration on can have other threads as well. The session thread ID does the narrowing, and the attribute that holds it is `gen_ai.conversation.id`.